`thinking: {type: "enabled", budget_tokens: N}` configures thinking on older Claude models in the Claude API, with `N` standing for the token budget. Older here means the models that came before the adaptive-thinking group of Fable, Mythos 5/5.1/5.2, Opus 4.6+ and Sonnet 4.6+, which use `thinking: {type: "adaptive"}`. Sending `budget_tokens` to Claude Opus 5.6, Claude Sonnet 5.6 or Claude Opus 5.5 returns a 400.

```typescript
thinking: { type: "enabled", budget_tokens: N }, // older models
```